**Which bearer token lists memory versions on Google Cloud**

On Google Cloud (Anthropic managed), the bearer token for reading a memory store's version history is a Google Cloud application-default access token, where the Claude API example uses `$ANTHROPIC_API_KEY`. The `Authorization: Bearer` header form is the same in both cases. For the beta List Memory Versions call below, the token comes from the command `gcloud auth application-default print-access-token`.

```bash
curl https://claude.googleapis.com/v1/projects/$ANTHROPIC_GOOGLE_CLOUD_PROJECT/locations/global/workspaces/$ANTHROPIC_GOOGLE_CLOUD_WORKSPACE_ID/invoke/v1/memory_stores/$MEMORY_STORE_ID/memory_versions \
    -H 'anthropic-version: 2026-10-21' \
    -H 'anthropic-beta: agent-memory-2026-07-22' \
    -H "Authorization: Bearer $(gcloud auth application-default print-access-token)"
```